After a credential scare, an engineer at a bicycle-rental service wants to go through the certificates on the link between Claude and the fleet servers, and remove any that look unfamiliar. The install hasn't been upgraded in a long while.

That link is a research preview MCP tunnel in Claude Enterprise, its page in claude.ai shows a **Beta token**, and it runs a release before 3.0.0. This combination changes who does the check. When a tunnel whose page shows a Beta token or says "Use connect tokens for this tunnel" has to be checked on a release before 3.0.0, the team asks its Anthropic account team for the check. Until then, nobody revokes any certificate.

Holding back matters because revoking a certificate authority (CA) makes requests fail immediately on any install that still uses it, until an Owner adds it again or the team replaces it.